Two requests with the same tools listed in a different order share no cached content on the Claude API, not even an unchanged system prompt or message history. The same total miss follows when one tool is added or dropped, and when the conversation moves to another model, since each cache is scoped to one model. Sorting tool definitions by name gives a deterministic order. The underlying cause of the tool-related misses is that `tools` render at position 0 of the prompt prefix.